Finding out what belongs in a document section, before any brainstorming or drafting, takes 5-10 specific questions from Claude, shaped by context and by what that part of the document is for. Long replies aren't required: the user is told that shorthand is fine, or that they can simply point out what matters to cover. This is the Clarifying Questions step of Stage 2, "Refinement & Structure", in Anthropic's doc-coauthoring skill from the anthropics/skills GitHub repository.